Every month, Hannah's agent processes timesheet exports for a construction firm, and every month someone has to explain again that one subcontractor's dates come in a different order. The agent is no better at the job in June than it was in January.

Giving the agent Claude's memory tool (`memory_20250818`) changes that cycle. The typical pattern runs over two sessions. In the first, Claude solves the problem and writes the pattern down in a file under the `/memories` directory. In a later session, Claude applies the learned pattern immediately, and so works faster. Over time the agent gets better at Hannah's specific tasks, and nobody has to re-explain the context in each conversation. Claude Sonnet 4.6 (`claude-sonnet-4-6`) and Claude Haiku 4.5 (`claude-haiku-4-5`) are among the models that support the tool.